**I'm writing one script for Claude Code's SessionStart hook. How can it tell whether the session is new or resumed, and what else does it get?**

Read the `source` field in the JSON input. It states how the session started and uses the same values as the event's matcher: `"startup"`, `"resume"`, `"clear"`, `"compact"`, or `"fork"`. A command hook receives this JSON on stdin.

Besides the input fields common to hooks, `SessionStart` can supply three optional ones: `model` (the active model identifier), `agent_type` (the agent name), and `session_title` (the session's custom title). Since these three are not always present, have your script test for them before using them, and branch on `source` for per-situation behavior.